**Design note: who controls Claude Tag's reach in a healthcare workspace**

Claude Tag, the Claude app that works in Slack, splits its reach controls between two roles in the Claude organization: Owners and Claude Tag admins, meaning people who hold the **Claude Tag Admin** permission. A healthcare organization keeping protected health information (PHI) away from Claude should know which role holds which control.

| Control | Who acts |
|---|---|
| **Respond in all channels** switch | Owner or Claude Tag admin only |
| Any **Enable Claude Tag** switch | Owner or Claude Tag admin only |
| Turning Claude on in a Slack Connect channel | Owner or Claude Tag admin |
| **Allow direct messages** toggle | Owner only |
| Limiting keyword search to channels Claude is in | An Owner |

Because a Claude Tag admin can switch Claude on in a channel, the permission carries real weight. Grant it only to people you trust to approve a channel as PHI-free. It also covers Slack Connect channels, which the workspace shares with another company: Claude replies in one only after it has been turned on there, and then with limited access.

Direct messages are shut at `claude.ai/admin-settings/claude-tag`, where an Owner selects **Edit** on the **Direct messages** row and turns off **Allow direct messages**. Channels are then the only way to reach Claude.

One capability has no off switch for either role. Claude can search public channels in the connected workspace by keyword, by default all of them, whether or not it was added. No admin setting disables that search; the available measure is the Owner's limit shown in the table.